**`data_residency` and `tags` in the Archive Workspace example response (Claude API)**

`data_residency` and `tags` are the two nested objects in the example Workspace that the Claude API's Archive Workspace endpoint returns. The first has three keys, `allowed_inference_geos`, `default_inference_geo` and `workspace_geo`. The second holds key-value pairs. This excerpt shows both and leaves out the remaining fields:

```json
{
  "data_residency": {
    "allowed_inference_geos": "unrestricted",
    "default_inference_geo": "global",
    "workspace_geo": "us"
  },
  "tags": {
    "env": "prod",
    "team": "platform"
  }
}
```